A research associate uploads an instrument export for conversion, and the automatic detection step doesn't recognize the machine. He assumes the file will have to be parsed by hand.

That conclusion would be premature. The instrument-data-to-allotrope skill in Anthropic's bio-research plugin, which converts lab files to Allotrope Simple Model (ASM) format, notes that the auto-detection in `scripts/convert_to_asm.py` covers only a subset of the vendors supported by the allotropy parsing library. A file that the script fails to detect may still have a native parser. The skill therefore tells Claude to check whether allotropy supports a user's file before falling back to manual parsing. The check is to list the vendors directly:

```python
from allotropy.parser_factory import Vendor

for v in Vendor:
    print(f"{v.name}")
```

If his instrument appears there, native parsing is the preferred route, since the fallback parser omits full traceability.